An accounting firm's operations lead, Gareth, has had a standard set of skills provisioned for month-end work in Excel. He wants staff to run those without making their own variants, and he would also like the thumbs-up and thumbs-down buttons gone from the Claude Office add-in.

Two slugs in the manifest's `disabled_features` key, a comma-separated list of features locked for users, cover this:

```bash
disabled_features='skills.authoring,thumbs'
```

`skills.authoring` blocks creating, editing and uploading skills. That includes the create/update tools, `/skillify`, `.skill` upload and drag-drop, and the skill editing UI. Running admin-provisioned skills is unaffected, so the month-end set keeps working.

`thumbs` blocks response feedback, meaning thumbs up, thumbs down and the follow-up prompt.